**Q: Our annual contract auto-renews with a 30-day notice window. Surely /review-contract wouldn't see an issue with that?**

It likely would. The /review-contract skill in Anthropic's legal plugin lists auto-renewal with short notice windows as a common issue, and its example is exactly a 30-day notice for an annual renewal. The skill lists four other common term and termination problems: long initial terms with no termination for convenience, no cure period for termination for cause, inadequate transition assistance provisions, and survival clauses that effectively extend the agreement indefinitely. Have a qualified legal professional review the analysis, since the skill does not provide legal advice.